**Q: Aren't `--update` and `--status` basically the same thing in the claude-for-legal study-plan skill? Both seem to check my progress.**

No, they do different jobs. In `/law-student:study-plan`, part of the claude-for-legal law-student plugin, `--update` revises the plan. It re-reads `session_history`, the log of completed sessions in `study-plan.yaml`, then adjusts the subject weightings and fills in the upcoming daily schedule. `--status` is a report. It shows what is on deck today or this week, how your scores are trending, and what is slipping.

```
/law-student:study-plan --update
/law-student:study-plan --status
```

Run the first command when you want recent results to change the weightings and extend the day-by-day schedule. Run the second when you want to see where you stand and what is scheduled next.